The Model Context Protocol (MCP) is an open standard that defines how large language models (LLMs) communicate with external systems. It creates a foundation on which an LLM can connect with outside systems, tools and applications, both to access data and to take actions. Anthropic gave this definition in its article "What is Model Context Protocol? Connect AI to your world," dated October 31, 2025.